**Q: No `scope` on an incoming token request from Claude Managed Agents. Malformed, or do I skip the scope check?**

Neither one. A token request carrying a workload authorization grant (beta, by request), the JWT that identifies the calling agent, might omit the `scope` parameter, and your authorization server has to handle both cases.

When `scope` is present, for instance `tickets:read`, check that the caller is allowed those scopes. When it is absent, fall back to your default scope and check that the caller is allowed that default. The check runs either way. If it fails, return a standard OAuth error such as `invalid_scope`.